The mid-conversation system messages feature, which lets a request to `/v1/messages` include `role: "system"` entries among its messages, comes with one availability limit and two data-handling eligibilities. Support extends to select Claude models only. The feature is eligible for HIPAA readiness. It is also eligible for zero data retention, with restrictions that apply to Covered Models. These messages flow through the standard inference path, and nothing is stored server-side after the response.